**Lecture notes: three columns for judging a Claude API cost change**

**Column 1: dollars per completed task.** Hiring a contractor by hourly rate alone ignores how many hours the job takes and whether it must be redone. Choosing a Claude model by token price has the same gap. Two consequences follow.

- A model priced higher per token can be the cheaper option. If it reaches a finished result in fewer turns, total spend may fall.
- A model priced lower can be the dearer one. Its failed attempt still bills its tokens, the retry is billed next, and the downstream cost of the failure comes on top.

**Column 2: quality.** Because failures drive cost, neither column is read alone. Every judgment about a lever takes cost and output quality together.

**Column 3: seconds.** A change can hold quality steady and still make responses slower. Batch processing is the foremost example. Re-running failures at higher effort, which is one way to rescue a failed task, adds latency as well. A project limited by both spend and speed reports seconds next to dollars.

**Where the columns get filled in.** The claude-api skill's `/claude-api cost-optimize` command works through its steps in order and covers request shape, caching, loop structure, output, batching, effort and model.

| Step | Role |
|---|---|
| Step 0 | Sets scope, quality bar and baseline |
| Step 3 | Validation loop |
| Step 4 | Delivers the cost profile and the changes |

Step 0's baseline is cost per task, and its quality bar is the project's eval, test suite or outcome checks for its model calls.

**Discussion prompt.** An agent's per-token price falls after a model switch while its retry count rises. Which columns do you need before calling that a saving?